**Q: I put `OTEL_LOG_MANAGED_SETTINGS=1` in our repo's project settings, but Claude Code's managed settings event still doesn't show the actual settings. Why?**

Project and local settings can't turn this on, because a cloned repository is able to write them. Put the variable in the `env` block of managed settings, user settings, or `--settings`, or set it in the environment that launches Claude Code:

```bash
export OTEL_LOG_MANAGED_SETTINGS=1
claude
```

Without it, the `claude_code.managed_settings_resolved` OpenTelemetry event (v2.1.274 or later) carries the managed sources and the policy helper's state, and leaves the settings themselves out. Once enabled from an accepted location, the event gains two attributes: the redacted `managed_settings.settings` and the `managed_settings.resolved_sha256` digest.